**Q: Am I correct that I can build a Claude subagent that reviews my code but has no way to change it?**

Correct, and it is the example Anthropic uses in its "Skills explained" guide of March 5, 2026. Subagents are specialized assistants in Claude Code and the Claude Agent SDK with their own context windows and specific tool permissions. The guide describes a code-reviewer subagent with access to the Read, Grep and Glob tools but not Write or Edit. When code is modified, Anthropic says, Claude automatically delegates to this subagent for quality and security review, without risking unintended code changes.